Just five Claude models can have refusals retried by the SDK when Microsoft Foundry is hosted on Azure: Opus 5.5, Opus 5, Sonnet 5.6, Sonnet 5.5, and Haiku 5.5. No Claude Fable or Claude Mythos model appears among them, and neither does Claude Opus 5.6. This limit describes client-side fallback, the beta middleware that resends a refused Messages API request to the next model in a list you set on the SDK client.